`Gateway sign-in` is a line on the **Status** tab of Claude Code's `/status` menu. It appears when your organization has you sign in with your company account to use its LLM gateway, the proxy that sits between Claude Code and the model provider. If the line reads `not signed in`, run the `/login` command.